**If I can build a type from the Python Claude Agent SDK by calling it like a constructor, that means I get an object with attributes back, right?**

Not always. The call form `ClassName(field=value)` is valid for both kinds of types in the Python Agent SDK, so it tells you nothing about what comes back.

When the class is a `@dataclass`, such as `AgentDefinition`, `TextBlock` or `ResultMessage`, the call produces an object, and attribute access like `msg.result` works. When the class is a `TypedDict`, such as `ThinkingConfigEnabled`, `McpStdioServerConfig` or `SyncHookJSONOutput`, the same call syntax gives you an ordinary dict. You then read values by key, as in `config["budget_tokens"]`. Only the dataclass types yield objects with attributes.